Protected health information (PHI) has to stay out of certain Claude Platform workspaces, even when a company is only passing it along for a customer. Holding a Business Associate Agreement (BAA) does not change this, because the service those workspaces use falls outside the BAA and lacks HIPAA eligibility. That service is Enterprise Frontier Safeguards (EFS), and the rule applies to any workspace using it.